**Stopping Claude Code from suggesting prompts altogether**

Someone who never wants Claude Code to propose a next prompt needs only one of three changes. From inside a session, open `/config` and switch off **Prompt suggestions**. In a settings file, give `promptSuggestionEnabled` the value `false`. In the shell, run `export CLAUDE_CODE_ENABLE_PROMPT_SUGGESTION=false`. When the settings file and the environment disagree, the one that wins is the `CLAUDE_CODE_ENABLE_PROMPT_SUGGESTION` variable.